Running a model and parameter sweep on a broken LLM eval yields numbers that mislead. For that reason, the audit comes before the sweep in two cases: when the user wants both phases, and when it is unclear which phase the user wants. This ordering rule belongs to the eval-audit-and-sweep skill in Anthropic's anthropics/cwc-workshops repository, where the audit is called Phase 1.